**Messages API and Managed Agents as consumers of an MCP tunnel**

The Messages API and Claude Managed Agents are the two Claude API surfaces that support MCP tunnels on Claude Platform, the feature that connects a workspace to private Model Context Protocol (MCP) servers. Each has research preview status for tunnels, and each covers all models. With the Messages API, the tunneled server's URL goes in the `mcp_servers` array. With Managed Agents, the tunnel's hostname is attached to an agent in the Claude Console.